The signing secret of a Claude Managed Agents (beta) webhook endpoint is a 32-byte value with the prefix `whsec_`, generated when the endpoint is created. It is displayed a single time, so store it securely right away. Its job is to let your server verify webhook deliveries. Put it in the environment variable `ANTHROPIC_WEBHOOK_SIGNING_KEY`, and the Python SDK client picks it up from there:

```python
import anthropic

client = anthropic.Anthropic()  # reads ANTHROPIC_WEBHOOK_SIGNING_KEY from env
```